A university IT dashboard marks every Cowork transcript as belonging to a departed employee, including staff who are at their desks. The developer's rule was simple: no email address means a deleted account.

That rule fails on the Compliance API's local session messages endpoint, which returns transcripts of sessions on users' machines for Claude Enterprise organizations. It doesn't resolve email addresses, so `user.email_address` is always `null` there, whatever the account's state. The fix is to join `user.id` against the list endpoint or the retrieve endpoint, shown here in cURL:

```bash
curl --fail-with-body -sS \
  "https://api.anthropic.com/v1/compliance/apps/sessions/local/{session_id}" \
  -H "x-api-key: $ANTHROPIC_COMPLIANCE_ACCESS_KEY" \
  -H "anthropic-version: 2026-10-21"
```

On those two endpoints, a `null` address means the account was deleted or the user is no longer a member of an organization the Compliance Access Key can read.